Mei's reviewers are often in meetings when the agent asks for a sign-off. Her prototype keeps a notebook cell running until somebody answers, and she doubts that this arrangement belongs in the live service.

The waiting itself does not live in her notebook. In Claude Managed Agents, a human-in-the-loop wait is durable: the session sits idle server-side via `requires_action`, the platform's native pause for input from the application, until her application responds.

What should change is the code that drives the session. The simple streaming loop in the Claude Cookbook's MongoDB Atlas fraud-review example, a Python notebook, is intended for development. For production, Mei should drive the session from a durable backend using the webhook pattern, and send the reviewer's answer from there once it arrives.